Tenable Hexa AI capacity is measured in tokens. Buyers add it in 1M-token packs, and the starting level is 10M tokens a month. The product's Claude Marketplace listing presents these terms under the heading "Buy only what you need". Hexa AI is the Claude-powered agentic AI engine of the Tenable One Exposure Management Platform.